**`open_telemetry` overrides environment variables as a whole**

`open_telemetry`, when passed to the Anthropic SDK client, overrides that option's `ANTHROPIC_OPEN_TELEMETRY*` environment variables as a whole, nested keys included. A nested key that you omit takes its default, even if its environment variable is set. The option is `openTelemetry` in TypeScript, Java and PHP, `OpenTelemetry` in C#, `option.With…()` in Go and `.open_telemetry()` in Rust.

```python
client = Anthropic(
    open_telemetry={"traces": {"content_mode": "content"}}
)
```

This Python client leaves out `traces.max_content_bytes`, so its spans use the default 0.75 MB content limit regardless of `ANTHROPIC_OPEN_TELEMETRY_TRACES_MAX_CONTENT_BYTES`.